Waiting too long to export can leave gaps: retention may already have taken a conversation out of the Compliance API, and for a chat or remote session that its user deleted, the message content no longer comes back. Claude Enterprise organizations should account for this by scheduling regular runs of their export of conversations from Claude in Chrome, the browser extension for talking to Claude in a side panel.